A shipping-rate agent calls a carrier whose API expects its key in an `X-Api-Key` header. On the developer's self-hosted Claude Managed Agents server, calls that use `Authorization` work, but the carrier rejects the key.

The key is an environment variable credential, so the sandbox holds a placeholder that the egress gateway proxy replaces. By default, the gateway makes that swap only in `Authorization`. To permit more headers, list them along with `Authorization` in `egress.swap_header_names`. For the Compose stack, the equivalent is `CMA_EGRESS__SWAP_HEADER_NAMES` in `.env`. Here the list would name both `Authorization` and `X-Api-Key`.

Moving the placeholder into a query string or a JSON payload won't help. The gateway writes the real value into request headers only, and never into a URL or a body.